Deliverables can sit at the end of a chain: one automated step triggers an automation, and that automation triggers the finished work. Each link in the chain stays clean and simple, and the linking comes afterward. Miro's Kate Hostetler regards this as the best way to build with Claude Cowork, and she said in a Q&A with Anthropic that it begins with zooming out. Hostetler is a Senior Product Marketing Manager at the company.